Some companies let their identity provider add users to Claude Enterprise automatically. A developer at such a company cannot send invitations with the Admin API, because invite creation through the API is unavailable under automatic provisioning. The rule covers both provisioning methods, JIT and SCIM, and the call that it rules out is `POST /v1/organizations/invites` (in the Python SDK, `client.organization.invites.create`).